A localization agency has already built and tuned a translator agent and a terminology-checker agent. When its lead agent spreads a 200-page website over many background workers, the agency wants those tuned agents available for the job.

In Claude Managed Agents (beta), that background job is a workflow run: the execution of a dynamic workflow, a program the agent writes to run many agents in phases. To let a run use agents that already exist, the agency lists them in the `workflows` member of the lead agent's `multiagent_20261001` block:

```text
workflows: {"type": "enabled", "predefined_agents": [...]}
```

The translator and the checker go in place of `[...]`. The list takes up to 20 entries, and they use the same entry forms as `subagents.predefined_agents`, the roster for direct delegation. This block type is available on platforms other than Amazon Bedrock.